A colleague at a game-wiki host likes to top up spending limits whenever a job stalls. One stalled session belongs to a page-rewriting agent, which ran out of allowance halfway through edits that turned out to be wrong.

On a self-hosted Claude Managed Agents server, such a session is `idle` with `budget_reached` as the `stop_reason.type` of its newest `session.status_idle` event. The turn isn't necessarily over, because the session can continue it when someone raises or removes the budget. A budget's amount is in cents, so "500" means $5.

Archiving the session rules out the continuation and doesn't require pausing the agent again. It can't be undone, though, and the session can lose `/workspace`. If the turn must never continue, the developer copies the session's files first and archives the session second.